**Stopping updates from installing an older Claude Code**

Two different needs are easy to confuse. The first is to keep Claude Code's background auto-updates and `claude update` from installing anything below a chosen version, and the setting for that is `minimumVersion`. The second is to block Claude Code from starting when it is older than a chosen version. Because `minimumVersion` constrains only what updates install, the second need takes an additional key, `requiredMinimumVersion`, placed in managed settings.